Five read-only tools make up the whole toolset of one patent connector in the Claude marketplace, so an assistant using it can search, look up and list records but cannot write to them. The tools are called `search_npl`, `list_vault_patents`, `list_portfolios`, `get_patent` and `find_similar_patents`. They belong to Patlytics, the connector for prior art, claims and portfolio search.